**Decision guide: using "Zero Trust for AI agents" in your role**

Anthropic's guide "Zero Trust for AI agents" applies Zero Trust to deployments of AI agents. The situations below match a reader's position to what the guide says.

**If you lead security.** CISOs and security leaders are directed to Parts I and II. Those two parts supply the threat landscape and the compliance context.

**If you design or build agent systems.** Architects and engineers should turn to Parts III, IV, and V, which are implementation guidance.

**If your defenses rest on a perimeter.** The guide's opening argument applies directly. Anthropic holds that perimeter-based cybersecurity defenses can't keep pace with modern threats, and that those threats are accelerating.

**If you work in a regulated industry.** The guide names healthcare, finance, and government among the regulated industries it has in mind. For them, it says, the framework does three things: it verifies agent actions, grants minimum necessary permissions, and contains damage when compromise occurs.

**If you are deciding what to strengthen.** Having the most advanced AI will not necessarily make an organization one of the best positioned for AI-accelerated threats, according to the guide. It points to two other qualities. One is fundamentals strong enough that AI-assisted scanning turns up fewer bugs to begin with. The other is agent deployments that were architected for breach from day one.